Jamal, an engineering lead, runs several Claude Code tasks at once and copies discoveries from one window to another by hand. He uses agent view (`claude agents`, research preview), where sessions run on his machine and he dispatches each one himself. He wants to know what else exists.

For the copying, cross-session messaging lets the sessions he runs pass findings to each other. For other ways to run Claude in parallel, he has these options:

- **Agent teams** coordinate multiple sessions that message each other.
- **Claude Code in the cloud** runs sessions in a managed cloud environment instead of locally.
- **Projects** has Claude coordinate parallel cloud sessions from one conversation and tell him which ones need him.

If he would like Claude to start and track the parallel work in place of dispatching it himself, Projects fits that need.